**`client.beta.sessions.retrieve` in the Python SDK**

`client.beta.sessions.retrieve` takes a session ID and returns that Claude Managed Agents (beta) session. The returned object has a `status` attribute holding the session's current status, which is `idle`, `running`, `rescheduling`, or `terminated`. In the example, `session` is a session object created earlier and `client` is the Python SDK client.

```python
retrieved = client.beta.sessions.retrieve(session.id)
print(f"Status: {retrieved.status}")
```